Lattice is a plugin on the Claude marketplace, where it appears under the tagline "Lattice, wherever you work." The listing presents Lattice MCP as the piece that links Lattice to Claude. What it connects is performance-management context, meaning the material found in meetings, feedback, goals and updates, so that this context is available inside Claude.